**Review of a Claude Code scheduling plan**

A developer proposed three jobs. Claude Code can schedule work through cloud scheduled tasks, Desktop scheduled tasks or `/loop`, and the comments below check each job against its option.

**Proposal 1: a nightly dependency audit with `/loop`, laptop shut down.**
Change this. `/loop` runs on your machine and needs both the machine on and a session open. It is restored on `--resume`, with exceptions. Work that should run reliably without your machine belongs in a cloud task, which runs in the cloud (Anthropic-managed by default), needs no machine or open session, and persists across restarts. Configure its connectors on the task itself, and expect auto mode for permission prompts by default.

**Proposal 2: a cloud task that reviews uncommitted edits each afternoon.**
This can't work, because a cloud task starts from a fresh clone and has no access to local files. Use a local task in Claude Code Desktop, the option for local files and tools. By default it runs against the working directory's current state, including uncommitted changes, which is what this job needs. Leave **Worktree** unselected in the **Edit** form. That checkbox, available when the folder is a Git repository, gives each run its own isolated Git worktree instead.

**Proposal 3: a cloud task that polls a build every five minutes while the developer works.**
The cloud minimum interval is 1 hour. `/loop` is meant for quick polling during a session: it allows 1 minute, reaches local files, and inherits MCP servers and permission prompts from the session.